**Review notes on an upgrade plan: self-hosted Claude Managed Agents 0.16.0 to 0.20.0**

An operator submitted this plan for a server that sits behind a firewall:

```text
1. Firewall: rename the /cma-onprem/ rules to /cma-server/
2. inference.headers: keep x_api_key, x_team, x-team
3. Environment: leave OTEL_LOGS_EXPORTER=otlp as it is
```

**Item 1: copy the rules instead of renaming them.** The plan is right that an upgrade from 0.16.0 or earlier needs rules for `/cma-server/`, since the new release calls those paths and requests can fail without them. Renaming removes the `/cma-onprem/` rules, though, and old sandboxes and the console on the server still depend on those. The firewall should end up with both sets.

**Item 2: this list stops the server from starting.** Release 0.20.0, unlike 0.18.0, treats an underscore in an `inference.headers` name as a hyphen, and it won't start with a reserved or repeated name. Here `x_api_key` turns into `x-api-key`, which is reserved, so delete it. The names `x_team` and `x-team` collapse into the same name, so keep just one of them.

**Item 3: make this a deliberate choice.** Release 0.18.0 ignores `OTEL_LOGS_EXPORTER`, but 0.20.0 acts on it. The value `otlp` sends the server log to your OpenTelemetry collector, and log lines can identify people. Unset the variable unless you want that export. Check the spelling if you keep it, because any value besides `otlp`, `console`, or `none` prevents startup.

The revised plan:

```text
1. Firewall: add matching /cma-server/ rules, keep /cma-onprem/ rules
2. inference.headers: keep x-team only
3. Environment: unset OTEL_LOGS_EXPORTER
```